# Artifacts in Claude Tag

Claude Tag, Claude working inside Slack, can take a conversation and produce a finished work product from it. That product is called an artifact: a generated document, page, chart or file that Claude posts or links in the thread so the team can use it. The contrast is with a chat reply. Typical artifacts include decision docs, customer replies, status memos, filed tickets, planning outlines and hosted web pages, and the user chooses which one by naming it.

## How a request runs

The request is an ordinary Slack message that mentions `@Claude`. It belongs in the thread or channel whose content is the raw material. Claude reads that discussion, reports its progress in the thread, and delivers the draft to the same thread.

## What has to be set up

Slack content is enough. A channel with no connections can still turn its discussions into artifacts. One kind of connection extends the feature: with an issue tracker such as Linear, Jira or Asana connected, Claude can file tickets from the draft. That connection is optional.

## Why the wording matters

The prompt determines what the draft is, so it should state both a format and a length. A request for "a doc" leaves Claude Tag to guess at the shape. A request for "a one-pager with a decision section" supplies the size and the required structure, and it returns the artifact the requester had in mind.